**When a token expires halfway through a debugging session**

Jonas has spent an hour poking at a remote MCP server when one call suddenly comes back refused. His habit is to disconnect, sign in again and reconnect from scratch.

The MCP Inspector makes that unnecessary. A server can refuse a single request mid-session with a `401` or a `403 insufficient_scope`, and the Inspector handles both without dropping the connection.

When the token has expired or been revoked, the Inspector performs re-authorization. It parses the server's `WWW-Authenticate` challenge, re-runs the OAuth flow, and the failed request is retried. A challenge using the `DPoP` scheme is read the same way as a `Bearer` one. The CLI retries the refused request automatically, while the web client asks Jonas to retry the action. A refusal caused by missing scopes is handled separately, through step-up authorization.